**Q: What could our gateway team learn from the session, agent, and environment IDs in traffic from self-hosted Claude Managed Agents? Who even mints those values?**

Your own server generates them. When the Claude API is the inference provider, model calls carry them in up to three headers: `anthropic-managed-agents-session-id`, `anthropic-managed-agents-agent-id`, and `anthropic-managed-agents-environment-id`. If `ANTHROPIC_BASE_URL` names a proxy or a gateway, the headers go to it, so your gateway team would receive them.

An ID reveals little on its own. It holds no name and no content, so it doesn't spell out what an agent is called or what a session discussed. It does encode one detail, the time when your server created that ID. No setting turns the headers off.